Contacting support or removing the `async_tools` field are the two remedies when Claude Managed Agents (beta) won't create a session because async tools aren't on offer. The reason may be the caller, the session's configuration, or a decision by Anthropic to stop offering the feature. In the response, this case appears as a 400 with the error code `async_tools_unsupported` and a message containing `is not available for this session`.